**Our support bot on the Claude Messages API sends the same product manual, tool definitions and sample replies with every ticket. Right now the ticket text goes first and the manual after it. Does the order matter for caching?**

It does. Prompt caching reuses a prefix, meaning the opening stretch of the request, so put everything static at the start: tool definitions, system instructions, context such as your manual, and examples. Then set `cache_control` on the block where the reusable material ends. The ticket follows it. In Python:

```python
response = client.messages.create(
    model="claude-opus-5-6",
    max_tokens=1024,
    system=[
        {"type": "text", "text": instructions},
        {
            "type": "text",
            "text": manual_and_examples,
            "cache_control": {"type": "ephemeral"},
        },
    ],
    messages=[{"role": "user", "content": ticket_text}],
)
```

Here `client` is `anthropic.Anthropic()`.